# How to Tune Compaction for a Long, Multi-Phase Agent

These steps cover SDK-based compaction in the Anthropic Python SDK (0.74.1 or later), where `tool_runner` replaces the conversation history with a summary after token usage passes a threshold. They follow a Claude Cookbook tutorial of November 24, 2025. An agent on Opus 4.6 should use server-side compaction, the recommended option for that model.

**1. Start from the default.** `context_token_threshold` defaults to 100k tokens, a good balance for general long-running tasks.

**2. Adjust it to the workflow.** A value of 50k to 100k suits multi-phase work with fewer, larger natural checkpoints, as well as workflows with expensive tool calls; it balances context retention and management. A value of 100k to 150k suits tasks that need substantial historical context. Compacting less often preserves more raw detail, though each call costs more.

**3. Choose the summarizing model.** The `model` key hands summary generation to a faster or cheaper model:

```python
compaction_control={
    "enabled": True,
    "model": "claude-haiku-4-5",
}
```

**4. State what must survive.** The `summary_prompt` key supplies a custom prompt that guides how summaries are written, which helps when particular information has to be preserved. This is a shortened customer service version:

```python
compaction_control={
    "enabled": True,
    "summary_prompt": """Create a focused summary that preserves:
1. COMPLETED TICKETS: ticket ID, customer name, category, priority, team, brief outcome
2. PROGRESS STATUS: tickets completed and approximately how many remain
3. NEXT STEPS: continue processing the next ticket
Format with clear sections and wrap in <summary></summary> tags."""
}
```